Whether a Claude for Government member may write a personal skill in Claude Desktop, or upload one from a file, is decided by administrators. Skills are reusable instruction sets that teach Claude a workflow, and a member can add their own only when administrators permit it. The setting that governs this permission is named **Let members create skills**.